The message `Skill "ship-local" is disabled via skillOverrides` concerns `/ship`, Claude Code's command for opening pull requests, and a version naming `steward` concerns `/steward`, which follows up on open ones. Who fixes it depends on where the cause is. For managed settings, your administrator makes the change. For your own settings, you delete the affected command's entry under `skillOverrides`.